**Owners and Claude Ship admins set up Claude Code Review**

Owners and Claude Ship admins are the roles in a Claude organization that set up Claude Code Review, the managed service that reviews pull requests in a set of GitHub repositories. They turn the service on and choose when reviews run and at what level. The timing and thoroughness of reviews are controlled for each repository.